A cell supervisor hears that a new job will add about thirty hours to his machines. Before accepting the number, he asks where it came from.

The date check in the quote-build skill of Anthropic's Claude for Manufacturing plugin is written to answer him. It defines the work content a job adds as setup plus run hours, broken out by work centre. Each operation's hours are taken from its winning rung on the hours ladder, a separate reference named `hours-ladder.md`, and Claude is told to name that basis beside the figure. The skill's example reads: "Cell B: 31.4 h, rung 2, closed-job actuals". If the load check was built on first-principles hours, Claude has to say so. The supervisor can then see whether the figure rests on closed-job actuals or on first principles.